Checking code one service at a time can leave serious vulnerabilities undetected, Anthropic wrote in its November 30, 2026 announcement of Claude Mythos 5.2 in AWS GovCloud (US). Among the flaws that can be missed are ones arising from the way systems connect and work together. Weaknesses that seem minor individually can be linked so that attackers reach sensitive information, take control of systems or disrupt key services. The term for such a linked series is an exploit chain.